**Q: DestVI gives me proportions, but I want one label per spot. I assume the plugin just picks whichever cell type has the highest proportion?**

Yes. The spatial transcriptomics reference in the Bio-Research plugin's scvi-tools skill (anthropics/knowledge-work-plugins) calls this the dominant cell type. DestVI's estimates sit in `obs` columns named `prop_` plus the cell type. Calling `idxmax(axis=1)` across those columns gives, for each spot, the name of the column with the largest value. That name still carries the prefix, so `.str.replace('prop_', '')` removes it, and the result is kept in `obs['dominant_type']`:

```python
prop_cols = [f'prop_{ct}' for ct in cell_types]
adata_spatial.obs['dominant_type'] = adata_spatial.obs[prop_cols].idxmax(axis=1)
adata_spatial.obs['dominant_type'] = adata_spatial.obs['dominant_type'].str.replace('prop_', '')
```

Here `cell_types` lists the cell types in the single-cell reference.